**When the worry is clients, not call volume**

Elena's Model Context Protocol (MCP) server handles rapid calls from one client well. Her concern is different: many clients connected together, clients coming and going, and many listeners waiting on notifications. She planned to open a dozen terminal windows to imitate it.

MCP Inspector load testing has a flag group for each case:

- **Multiple sessions:** `--load-connections`
- **Session churn:** `--load-churn` and `--load-churn-calls`
- **Notification fan-out:** `--load-subscribe`, `--load-subscribers` and `--load-subscribe-wait`

Multiple sessions matches her many connected clients, session churn matches the coming and going, and notification fan-out matches the listeners. Each flag requires `--load`, which the CLI accepts only with `--method tools/call`. Certain pairs of `--load-*` flags cannot be combined, and those exit `1` with the envelope `code` `load_flag_conflict`.